A developer renaming an MCP connector server for Claude Opus 5.6 in Go edits `MCPServers` and `Tools`, plus `ServerName` on the `mcp_tool_use` blocks of a running conversation. In C#, the same three fields are `McpServers`, `Tools` and `ServerName`, so only the capitalization of the first differs from Go. Java and PHP use `mcpServers`, `tools` and `serverName`. In the API itself these fields are `mcp_servers`, `tools` and `server_name`.